**Turning a working law firm review into something reusable**

An outside counsel review that comes out right in Claude Cowork can run with the team's guidelines and format from then on, after a few minutes of conversation. First the user gives Claude the variance thresholds and the talking-point format. Next comes a request to make "what we've done in this task so far into a skill", with a name attached. The result needs the user's review, and saving if Claude has not saved it. The suggested name for this skill is `/counsel-spend-review`.